`super.execute(ctx, name, input)` returns the result that a TypeScript driver for Anthropic's beta browser toolset can edit before Claude reads it. The override below passes `get_page_text` output through `redact`, a function you write. `MyBrowser` is your driver class.

```typescript
import type { BetaToolsetCallContext } from "@anthropic-ai/sdk/helpers/beta/toolsets";
import type {
  BetaBrowserMemberInput,
  BetaBrowserMemberName
} from "@anthropic-ai/sdk/resources/beta";

class RedactingBrowser extends MyBrowser {
  protected override async execute(
    ctx: BetaToolsetCallContext,
    name: BetaBrowserMemberName,
    input: BetaBrowserMemberInput
  ) {
    const result = await super.execute(ctx, name, input);
    return name === "get_page_text" ? redact(result as string) : result;
  }
}
```

Because of the override, the SDK counts all members (browser operations) as implemented. Disable the unserved ones in `configs`.